**Q: Claude is spreading through our company in every form: individuals, managed rollouts, agents. Which part of Claude's data does Glow use to track that?**

Glow ingests the activity feed of the Claude Compliance API. It uses that feed to complete its picture of AI adoption and security posture across an organization's Claude workspace, enabling consistent governance and security controls across every form of Claude adoption, from individual users to managed deployments and agentic integrations.

The activity feed is a stream of events. For Claude Enterprise it covers user logins, admin actions, and configuration changes; for Claude Platform it includes admin, system, and resource events. The Compliance API is available to Claude Enterprise plans and Claude Platform customers, and Glow has a setup guide for the integration.